**`availableModels` and Claude Code fast mode**

`availableModels` is an organization's allowlist of models, and it can block fast mode in Claude Code. Running `/fast` can switch the session to a different model that supports fast mode. If the allowlist leaves out that target model, the request is refused with "is not in your organization's allowed models". A session already on an allowed model with fast mode support avoids the problem: `/fast` enables fast mode on that model and performs no switch.